**`client requests are open` warning during a gateway load test**

*Running with `load_test_mode` and I still get the `client requests are open` warning. Does that mean my test traffic is being queued?*

No. In a load test that uses `load_test_mode`, requests to the Claude apps gateway don't wait at the concurrent upstream request limit, which is 256 per replica by default. The replica logs the warning anyway.

Outside a load test, a request arriving at a full replica waits for a free slot, and the warning accompanies that overload. With `load_test_mode`, the waiting at this limit is skipped while the log line remains, so seeing it in your test isn't evidence that requests were held there.